Technicians repairing wind turbines use a troubleshooting assistant over patchy connections, and streamed answers often cut off halfway. The developer needs a rule for what to send next.

The assistant uses message threads, a beta of the Claude Messages API (header `message-threads-2026-08-12`), where continue requests carry only new messages. When such a stream drops before `message_stop`, the first step is to send that same continue request again. The retry can be rejected with `thread_already_continued` or `thread_continue_in_flight`, because the server may have saved the response or may still have been generating it when the connection broke. In that case the app replays the full conversation in a new create request, and replaying its exact copy is safe.

With a strict tool or a JSON output format, it should start a new thread without the dropped response instead. The SDK thread helper doesn't retry a continue request after a dropped stream.